Per-user attributes named `extension_c2995f31…_<key>` have no effect on the Claude Office add-in when its token is issued by an organization's own Entra app instead of Anthropic's. Such an organization can serve per-user values from a bootstrap endpoint. It can also build equivalents on its own app: a directory extension for each needed config key, carrying exactly that key's name, added as an optional claim on the ID token (delivered as `extn.<key>`) and written as `extension_…_<key>` with its own app ID minus hyphens. This is the bring-your-own Entra app setup, selected with `graph_client_id`.